**What `stop_reason: "max_tokens"` tells a tool-calling application**

A `stop_reason` of `max_tokens` in a Claude Messages API response means that generation hit the output limit set by the request's `max_tokens` parameter and was cut off there. This can happen during tool use, when Claude is working with the tools listed in the request's `tools` parameter. The remedy is a retry: send the request again and raise `max_tokens`. A request that was cut off at `max_tokens=1024`, for instance, should be repeated with a larger number.